**Q: I'm building a browser client with the Claude Agent SDK for TypeScript. Am I stuck with WebSockets? Also, can I get suggested follow-up prompts to show my users?**

WebSockets aren't the only choice. Version 0.3.169 added an `sse` option, typed as `SSEOptions`, to `BrowserQueryOptions`. It is an alternative to the `websocket` option for browser SDK consumers who prefer Server-Sent Events.

Follow-up suggestions came later. Version 0.3.193 added a `promptSuggestions` option to the Browser SDK's `query()`, which opts the remote CLI into emitting follow-up suggestions. It is an opt-in, so your browser client has to pass `promptSuggestions` to ask for them. If you want both features, use 0.3.193 or later of the Claude Agent SDK for TypeScript, since `sse` was already available by then.